**List and Get Connector Request Blocks**

Two `GET` endpoints in the beta Claude API read Connector Request Blocks, which keep an organization's members from asking for a directory connector:

```
GET /v1/organizations/connector_request_blocks
GET /v1/organizations/connector_request_blocks/{directory_connector_id}
```

List Connector Request Blocks returns the organization's blocks with the most recently set first. Get Connector Request Block retrieves the organization's block for the one directory connector whose ID fills the `directory_connector_id` placeholder.